# Which Create Skill Request Fits Your Platform?

Creating a Skill is a multipart POST to a path ending in `/v1/skills`, with files in `files[]`. The URL and the credentials depend on where you reach Claude. The endpoint lists `anthropic-version` and `anthropic-workspace-id` as optional string headers. All four requests below set the version to `2026-10-21`, and only the AWS request sends the workspace header.

**If you call the Claude API directly,** send your API key as a bearer token.

```bash
curl https://api.anthropic.com/v1/skills \
    -H 'Content-Type: multipart/form-data' \
    -H 'anthropic-version: 2026-10-21' \
    -H "Authorization: Bearer $ANTHROPIC_API_KEY" \
    -F 'files[]=@/path/to/file'
```

The example response for this call shows `source.type` as `"custom"`.

**On Claude Platform on AWS,** the region is part of the host name, and the workspace goes in a header.

```bash
curl https://aws-external-anthropic.$AWS_REGION.api.aws/v1/skills \
    -H 'Content-Type: multipart/form-data' \
    -H 'anthropic-version: 2026-10-21' \
    -H "Authorization: Bearer $ANTHROPIC_AWS_API_KEY" \
    -H "anthropic-workspace-id: $ANTHROPIC_AWS_WORKSPACE_ID" \
    -F 'files[]=@/path/to/file'
```

**For Google Cloud (Anthropic managed),** the project and workspace appear in the path, and `gcloud` prints the bearer token.

```bash
curl https://claude.googleapis.com/v1/projects/$ANTHROPIC_GOOGLE_CLOUD_PROJECT/locations/global/workspaces/$ANTHROPIC_GOOGLE_CLOUD_WORKSPACE_ID/invoke/v1/skills \
    -H 'Content-Type: multipart/form-data' \
    -H 'anthropic-version: 2026-10-21' \
    -H "Authorization: Bearer $(gcloud auth application-default print-access-token)" \
    -F 'files[]=@/path/to/file'
```

**With Microsoft Foundry,** the resource name starts the host, the path begins with `/anthropic`, and the key goes in an `api-key` header. This is the one request of the four without an `Authorization: Bearer` header.

```bash
curl https://$ANTHROPIC_FOUNDRY_RESOURCE.services.ai.azure.com/anthropic/v1/skills \
    -H 'Content-Type: multipart/form-data' \
    -H 'anthropic-version: 2026-10-21' \
    -H "api-key: $ANTHROPIC_FOUNDRY_API_KEY" \
    -F 'files[]=@/path/to/file'
```